**Shopify and the Ledger as Inputs to the Business Pulse**

Anthropic's Small Business plugin, published in the anthropics/knowledge-work-plugins repository on GitHub, includes a skill named business-pulse. The skill guides Claude in assembling a report for a business owner, called the pulse, from the tools that owner has connected. Its "More sources" reference brings in two further inputs, Shopify and the accounting ledger. Neither is a prerequisite: the pulse is still built from whatever happens to be connected, and it degrades gracefully when something is missing.

Shopify data is divided between two parts of the report. Orders and revenue, for today and for the trailing 7 days, go to Revenue & Sales. The other three pulls go to the Watch List: fulfillment status, refunds and returns, and low-stock alerts on products that are moving.

Fulfillment status receives particular weight. The skill describes orders that are unfulfilled past SLA (service-level agreement) as "the most actionable thing in the pulse" and says that unfulfilled orders past their promised window belong near the top. It gives three reasons. Such orders are time-sensitive, they become complaints, and no other section of the pulse would bring them to light.

The ledger has a different job. Whether the owner uses MYOB, NetSuite, QuickBooks, Xero, or Zoho Books, the connected ledger is the system of record for cash, revenue, and accounts receivable (AR). The pulse therefore reports the same number that the owner's bookkeeper or controller sees. The five ledgers are treated as peers, and none outranks another. A pulse built on Xero has the same metrics and the same sections as one built on NetSuite, and only the tool names differ.